"Read-only orientation commands (ls, cat, grep, find) are not state-changing" is a sentence Anthropic added to its prompts after measuring them. It sits in the Hard rule, the paragraph requiring an advisor call before a task's first write, in both the Haiku coding block and the Opus checkpoint block for the Claude API's beta advisor tool. The reported pass-rate gains, roughly 7.5 percentage points for Claude Haiku 4.5 on coding and roughly 7 to 10 for Opus executors on under-calling tasks, therefore belong to close variants of the published text.